A fitness studio owner wants members to attend online classes from the studio's website, with the class schedule and branding visible beside the video. The classes already run as Zoom meetings, and she wants them to start and be joined the usual way. Her contractor needs to pick the right Zoom tool.

The "Custom Meeting UI (Web)" guide in the partner-built Zoom plugin (anthropics/knowledge-work-plugins) recommends Zoom Meeting SDK Component View when:

- the app must join a real Zoom meeting;
- the meeting should render inside the page's own layout;
- custom placement and styling are needed around the Zoom meeting UI;
- Zoom meeting semantics, such as real meeting join/start behavior, are still wanted.

The studio's request meets all four conditions. The classes are real meetings, they sit within the site's layout, the surroundings are styled, and joining works as in Zoom. Component View is therefore the contractor's choice.